A failure in a queue backed up a billing job, which broke a customer-facing page, and the new hire taking over the rotation cannot follow the chain in prose. For cases like this, the `oncall-handoff` report template in Anthropic's claude-tag-oncall plugin has a rule: when an incident's explanation involves more than two systems, Claude should post a simple mechanism flow diagram. It is boxes and arrows showing what broke, what it hit, what the user saw, and what recovered it. The diagram goes out as its own message with a one-line caption, separate from the incident's four-line block in the report. With three systems involved, the new hire's case meets the condition; an explanation involving only one or two systems does not trigger it.